An inside sales rep at an education-technology company finishes six recorded calls by five o'clock. He still owes each prospect an email, and his manager complains that the customer records are always days behind.

Claude has a command for this, described on Anthropic's Claude for sales page:

```
/sales:call-summary
```

It takes a call transcript from Gong or Fireflies and turns it into three outputs: the follow-up email, the next steps, and structured CRM fields. The fields are use case, competition, decision process, and risks.

The rep stays in the loop, since reps review and send what the command produces. Anthropic says the result is that "the record stays current without an evening of data entry," which answers both the rep's backlog and his manager's complaint.